**Q: I'm estimating headcount for EFS. Beyond the admins who configure it, do we need anyone else if we use our own S3 bucket?**

Yes, you need reviewers. With Enterprise Frontier Safeguards (EFS, in beta) on Claude Platform on AWS, customer-owned storage, which is your own bucket, requires Anthropic Human Review to be off. That moves the review of Safety Cases to people at your organization, and this work continues after setup is done. Your staffing list therefore has three roles: a cloud admin, an Organization Admin, and your reviewers. While you're planning, dedicate the bucket to one Anthropic organization only, and note that using customer-owned storage can permanently turn on Access Transparency.